**Reading the stop commands for a Claude Enterprise MCP tunnel stack, piece by piece**

Stopping the tunnel stack is the second step of removing a Claude Enterprise MCP tunnel, and it is done on every install. The Helm form, for an install named `mcp-tunnel`, has three parts:

```bash
kubectl -n mcp-tunnel scale deployment/mcp-tunnel --replicas=0
kubectl -n mcp-tunnel wait --for=delete pod --timeout=330s \
  -l app.kubernetes.io/instance=mcp-tunnel,app.kubernetes.io/component=gateway &&
  helm uninstall mcp-tunnel -n mcp-tunnel
```

`--replicas=0` takes the deployment down to zero pods. The `wait` allows up to 330 seconds for the gateway pods, chosen by the two labels, to be deleted. The `&&` holds `helm uninstall` back until that wait succeeds. When the wait times out, inspect `kubectl -n mcp-tunnel get pods` for a stuck pod before a second attempt.

Installs managed by Argo CD or `kubectl apply` (Kustomize counts as the latter) use the Helm instructions wherever they have none of their own. They keep the first two parts and omit both the `&&` and `helm uninstall`:

| Tool | Before the commands | After the pods are gone |
| --- | --- | --- |
| Argo CD | Turn off automated sync | Delete the install's Application |
| `kubectl apply` | No extra step | Delete the resources in the install's manifests from the cluster |

Docker Compose also chains two commands, the first stopping the tunnel client and the second removing the containers:

```bash
docker compose stop tunnel-client && docker compose down
```

Because `docker compose` appears twice, a project flag must too. For each additional project from this directory that `docker compose ls -a` reveals, rerun the line with `-p <name>` after both uses. Any daily renewal for the install also comes off the host's schedule.